**Why did Claude Code refuse to `/fork` my session? I started it with a `--tools` allowlist.**

That launch flag is the cause. In Claude Code, `/fork` copies the current conversation into a new background session while the original keeps running. A session started with launch flags that the copy wouldn't inherit can't be forked, and a `--tools` allowlist or a replaced system prompt are two examples of such flags. Claude Code tells you that it can't fork instead of producing a partial copy.

Sessions dispatched from agent view, the research-preview screen opened with `claude agents`, fork normally. The copy of such a session launches with the same agent definition and the same appended instructions as the session it came from.